A finance analyst at a classifieds company is estimating what automated screening would cost. Each listing has a description and a photo, and she needs to know how many model requests one review takes.

For the pipeline in Anthropic's "Content policy enforcement with Claude" cookbook, the count is one. A stage called the extractor reads each submission, text and image together, into typed fields with a single API call to Claude. The cookbook states, "That call is the entire per-review cost."

Nothing else in a review calls a model. The policy was compiled into rules earlier, at authoring time, and the rule engine that turns the extracted fields into a verdict is plain Python. Her estimate therefore counts one API call per listing reviewed.